**The Prove your domain dialog for my Linked billing app shows some text about our organization having 20 domain names, and there's no record to copy. Can I skip past it?**

You can't. Normally that dialog box in the Claude Console gives you a DNS TXT record for proving the domain of your Linked billing app (Claude Platform OAuth, beta). When it shows a message where the record should be, you're blocked until the issue the message describes is resolved. Already having 20 domain names in your organization is one example of what it might say.

For help clearing it, contact Anthropic support at `https://support.claude.com/en/articles/9015913-how-to-get-support`.